**Q: How does an OSS review from the ip-legal plugin wrap up? Does Claude choose what happens next?**

The lawyer chooses. The oss-review skill in Anthropic's claude-for-legal GitHub repository tells Claude to end the review with a next-steps decision tree, a set of options for what to do next, following the `## Outputs` part of the plugin's CLAUDE.md. Claude is told to customize the options to what the review just produced. There are five default branches: draft the X, escalate, get more facts, watch and wait, and something else. The skill describes these as a starting point, not a lock-in. In its words, "The tree is the output; the lawyer picks."